**Your deployment tool determines how MCP tunnel setup is rerun**

Once the stored domain is gone from a Kubernetes install of a Claude Enterprise MCP tunnel with a setup-issued server certificate, setup has to run at once. How you trigger it depends on the tool. Argo CD users start a full sync and set nothing for `setup.force`. Everyone else on Helm runs the `helm upgrade` command they prepared earlier, with one addition placed after `-f values.yaml`: `--set setup.force=true`. Research preview tunnels need release 3.0.0 or later before this procedure applies.